`the work item carried no sessions token` in a self-hosted Claude Managed Agents (beta) worker log, together with a failed work item, means the work item's per-session `secret` never reached the worker. In Go it is the `ErrSessionMemoryNoToken` error, and the field is `Secret` in Go and C#. Either your code did not forward the secret, or memory stores on self-hosted sandboxes are not enabled for your organization. Forward the secret. Contact support if a worker that polls and runs sessions in one process still logs this.